`commonroom_create_segment` is the tool that the Common Room `watchlist` skill uses to save a watchlist as a segment. The skill tells Claude to offer this when the list of accounts or champions is defined by filters, and to create the segment only with the seller's approval. Saving keeps the list current and lets later runs start from it. When a saved watchlist segment already exists, the skill reuses it.